The founder of a young hedge fund is learning who keeps the books and works out fund values for established managers, and how large those providers are. One provider is Morgan Stanley Fund Services (MSFS). As Anthropic described it on December 18, 2026, MSFS provides key back-office operations for hedge funds and serves more than 350 hedge fund clients globally. Its work runs from keeping their books and records to calculating what their funds are worth and serving their investors. It has nearly $1 trillion in assets under administration. The same article reported that MSFS was working with Claude and embedding agents powered by Claude Opus 5.5 in its operations.